**Q: If old turns get cleared on Anthropic's side, my prompt cache stays intact, right? I'm not touching the history myself.**

Not quite. Context editing, the Claude API feature that clears older content of a long conversation on the server, restarts the prompt cache at the point of the clear, and it does so every time it clears. The content after that point has to be processed again.

Two practices follow. Clear enough at once that each restart is worth it. Then test recall on your eval, to confirm that Claude still handles questions that depend on earlier content.

It still compares well with trimming history in your own code on every turn, which restarts the cache every turn. Context editing restarts it only when a clear happens.